Half-done work and a script that has already exited is a known pitfall of driving Claude Managed Agents (beta) from the shell with Anthropic's `ant` CLI. The loop treats the first idle event as its cue to quit, yet an agent also goes idle when it needs something from a person, such as approval for a paused call. Running `ant beta:sessions connect` with the session ID lets that person answer. The case is identified by a `session.status_idle` event carrying `stop_reason.type: requires_action`.